Three needs arise when a Claude Fable 5.1 lead agent works in parallel with the subagents it delegates coding tasks to: it must regain control after a launch, receive results afterward, and be able to pause by choice. A launch tool that returns at once covers the first need. A later `user` message carrying each finished result covers the second, and a dedicated wait tool covers the third. Together they make up the setup for non-blocking delegation.